The agent's copy of a dynamic workflow is what comes back when a Claude Managed Agents (beta) agent is asked to print the plan it started a run with. The agent writes the workflow out again from its own context. No stored original is fetched, since the Claude API returns the workflow on no stream or endpoint. The result is therefore not a record of what ran, and whoever passes it to a user should say so. Its phase names can be checked against the run's `workflow_run.created` event.